Xcode DerivedData, leftover plugin clones and browser-profile caches are all described as regenerable caches, which is to say they can be produced again after deletion. On a Mac that runs Claude Code agents, these three kinds of cache are cleared by a plugin from the Claude marketplace named MSApps Mac Agent Hygiene, whose purpose is to stop the disk from filling up.